**`egressProxyUrl` with a local forwarding proxy**

`egressProxyUrl`, the managed key that pins a proxy in Claude Desktop on 3P 1.44121.1 or later, can point at a forwarding proxy running on the device itself. Write that address as `http://127.0.0.1:<port>`. An `https://` loopback proxy cannot pass TLS verification from inside the sandboxed shell, the isolated environment where the agent's task commands run, so those commands fail to connect. The app logs a warning at sandbox start when it sees that combination.